# Comparison: Three Analysis Commands in the Product Management Plugin

Anthropic's Product Management plugin has three slash commands that analyze evidence. They differ in what they examine: users, competitors, or product metrics.

| | `/synthesize-research` | `/competitive-brief` | `/metrics-review` |
|---|---|---|---|
| Works on | Interview notes, survey data, support tickets | Competitors | Product metrics |
| Produces | Themes, personas, opportunity areas with supporting evidence | A brief with feature comparisons, positioning analysis, strategic implications | Trends, comparison against targets, actionable insights |
| Skill on the subject | `user-research-synthesis` | `competitive-analysis` | `metrics-tracking` |

The inputs set the commands apart. With `/synthesize-research`, existing research is turned into structured insights, and in the plugin's example workflow that material can be pasted in, uploaded as files, or pulled from connected sources. With `/competitive-brief`, the command itself researches the competitors before writing its brief. With `/metrics-review`, the material is the product's metrics, which are analyzed and set against targets.

Each skill also covers its own methods. Thematic analysis, affinity mapping, persona development, and opportunity sizing belong to `user-research-synthesis`. Feature comparison matrices, positioning analysis, and win/loss analysis belong to `competitive-analysis`. The `metrics-tracking` skill takes in the product metrics hierarchy, OKRs for goal setting, dashboard design, and review cadences.

A stack of interview transcripts therefore goes to `/synthesize-research`, a question about a rival's features goes to `/competitive-brief`, and a check of results against targets goes to `/metrics-review`.